**`billing_policy` and its beta requirement**

`billing_policy` is the part of a Claude API request that triggers the beta header requirement for linked billing. Linked billing is in beta on the Claude API, and any request carrying `billing_policy` has to send the beta header `user-profiles-billing-2026-10-01` along with it. The rule applies request by request. When the same application makes a call without `billing_policy`, that call doesn't need the header.